**Why would Ramp build for AI models that aren't out yet instead of the ones it can use today?**

Ramp CTO Rahul Sengottuvelu's reason is shipping time. In his Office Hours conversation with Boris Cherny, creator of Claude Code at Anthropic, he put it this way: "We've tried to build for what comes three to six months down the line, because when you're building for what's available today, it might already be too late by the time you ship." The horizon he named is three to six months, and he described it as something Ramp has tried to do. The same idea gives the episode its title, "Building for the model that doesn't exist yet."